Building for what is available today carries a risk: by the time the work ships, it might already be too late. For that reason Ramp has tried to build for what comes three to six months down the line. The reasoning was given by Ramp CTO Rahul Sengottuvelu when he discussed Claude Code and future models on Office Hours with Boris Cherny, the interview series on claude.com.